**Alpine support and ripgrep in Claude Code**

Alpine and other musl-based Linux distributions became supported in Claude Code 1.0.73, and that support required a separate ripgrep installation. The default handling of ripgrep changed in version 1.0.84, when Claude Code switched to its built-in copy. Users who do not want the built-in ripgrep can opt out of the default by setting `USE_BUILTIN_RIPGREP=0`.